What if you want the Anthropic TypeScript SDK to send a Claude API request but leave the body to you? One method returns early, once a successful response's headers are in, and it never reads the body. You receive the raw `Response` and can parse or stream it however you like. The method is `.asResponse()`, available on the `APIPromise` that most SDK methods return.

```typescript
const client = new Anthropic();

const response = await client.messages
  .create({
    max_tokens: 256,
    messages: [{ role: "user", content: "Name three rivers" }],
    model: "claude-opus-5-6"
  })
  .asResponse();
console.log(response.headers.get("X-My-Header"), response.statusText);
```